Anthropic's product-management plugin includes a skill called synthesize-research, which organizes user research into findings and recommendations. Among its tips is an instruction that Claude be explicit about confidence levels, meaning that it should state how sure each finding is. The skill illustrates the point with a small sample: "A finding from 2 interviews is a hypothesis, not a conclusion."